**Shell commands and MCP servers in SSH remote sessions**

Shell commands and MCP (Model Context Protocol) servers that the Claude Code engine starts on a Linux or macOS host start as the SSH user. This applies to SSH remote sessions in Claude Desktop on third-party (3P), where the engine runs on a machine reached over SSH and the interface stays on the device. Because these processes carry that user's identity, administrators should review the user's rights on the host, `sudo` rules included. Claude Desktop 1.40609.0 or later is required.